**Q: Best way to make Claude Design output look like our product?**

Set up a design system, which is the recommended route. A design system keeps your colors, type and components in one place in Claude. With it, Claude Design builds prototypes from your own components, such as your product's real buttons and forms, instead of drawing lookalikes.

An organization can set a default design system, and Claude then uses it for any design the team starts, unless a teammate picks their own default or turns the organization's off for themselves. If you'd rather skip setup, the alternative is to ask for the design from a Claude Code session inside your repository, where Claude picks up colors, type and spacing from the code.